To see demand for each SKU (stock-keeping unit) at each location, and to follow how a supply chain network serves it, a Claude user can turn to a Marketplace integration that lists this as a capability. Routing questions, whether strategic or tactical, are claimed too, with cost savings and better service levels as the stated goals. These claims come from the Claude Marketplace listing for Optilogic.